**Q: Can I skip evals and auto-adopt each new Claude version? Surely the latest one wins on price and quality.**

Keep the evals, because Anthropic's measurements include exceptions. On SWE-bench Pro problems, two upgrades solved more tasks but cost more per solved task: Claude Opus 5 against Claude Opus 4.8, and Claude Fable 5.2 at `high` effort against Claude Fable 5.1. A research benchmark showed the reverse trade, with Fable 5.2 costing less per task than Fable 5.1 at each effort level and scoring lower.

On the coding benchmarks Anthropic measured, no upgrade within a model family solved fewer tasks, and most cost less per solved task. That result covers coding only, so compare score and cost per completed task on your own workload before switching.